**One question decides where each test attempt is written**

A bicycle-repair chatbot built on the Claude API is tested nightly, and every attempt lands in one log: full answers, answers that stop mid-step, and requests that never returned. The developer cleans it by hand each morning.

The eval runner, the code that executes the test cases, can sort attempts itself by asking whether each one produced scorable output.

- **No scorable output:** write the attempt to `errors.jsonl`, a sidecar file kept beside the results, together with a failure class.
- **Output produced:** write a row to `results.jsonl` that carries the response's `stop_reason`. If the response hit the `max_tokens` limit, the row also carries `status: truncated`.

Under this rule a request that timed out never appears in `results.jsonl`. A derailleur guide cut off at step four does appear there, marked as truncated, and is not averaged in as a wrong answer.